**A question in the middle of other work**

Owen edits podcasts all day. Whenever he wants to ask Claude something, he leaves his audio software, hunts through browser windows for the right tab and loses his train of thought.

The Claude desktop app brings the same chat onto his computer and adds quick entry from anywhere, meaning a way to start a message to Claude from wherever he is working. He installs the app and uses quick entry when a question comes up mid-edit.

His platform affects what else is included. On Mac, quick entry also lets him send screenshots and dictate. With a Mac, Owen can capture a confusing export dialog and send the picture through quick entry, or speak his question aloud instead of typing it.